A Zoom chatbot sometimes needs a person to choose one item, whether that is a channel, another user, or an entry from a fixed list of options. For all three of these jobs, the Zoom plugin's team-chat skill says a dropdown can be used. The plugin is a partner-built Claude plugin published in the GitHub repository anthropics/knowledge-work-plugins, and it lists these uses in an example titled "Dropdown Selects (Chatbot API)", which covers Zoom's Chatbot API.